A finance lead asks the engineering team how high the company's Claude API costs are allowed to go each month. That ceiling is the organization's spend limit, which comes with the usage tier that the organization is on. The team can answer by opening the Claude Console and going to the Spend limits page, located at https://platform.claude.com/spending/spend-limits.